**`SpareProcess.claim()`**

`claim({ prompt, options })` is a method on `SpareProcess`, the alpha handle that `prewarm()` returns in TypeScript Agent SDK v0.3.282 or later. It binds the started Claude Code process to a session in `options.cwd`, which is required, and sends the first message. Like `query()`, it returns a `Query` synchronously, and it can be called only once. The `ClaimOptions` can also set `additionalDirectories`, `model`, `permissionMode`, `maxThinkingTokens`, a flag-settings overlay in `settings`, `appendSystemPrompt`, `title`, `agents`, and per-session tokens in `env`.

```typescript
const q = spare.claim({
  prompt: "Summarize this project",
  options: { cwd: "/work/project" },
});
```